**Which plans and platforms get Background computer use?**

Background mode for Claude's computer use, as announced by Anthropic on September 2, 2026, is in beta in the Claude Desktop app on macOS. It is for individual accounts on the Pro and Max plans. Within the desktop app, it works in Claude Cowork and Claude Code, where Claude can click, type, and open apps on the Mac while you keep working in a different window. Those are the conditions for the beta: the desktop app, a Mac, and a Pro or Max individual account.